A logistics company runs a nightly job that copies staff roles from its HR system into its Claude Console organization, including promotions to admin. Nobody is around to sign in at night, and the job's access token comes from a federation rule with the `org:admin` scope, which can't manage admins.

Giving a member a role is a sensitive action in the Claude Admin API, a request that changes who has access, and API keys are blocked from sensitive actions by default. An admin can make an exception for API keys in two cases: a tool can't send an access token, or an automated job has to manage admins. This job is the second case.

The exception is the **Allow API keys to perform sensitive actions** setting on the Console's Security page. If the job uses a personal key or service account key, the linked account must also be an admin.